Google Workspace admins decide who can install or use Claude for Google Workspace, the beta extension that adds a Claude sidebar to Google Docs, Sheets, and Slides. They do this through Google Workspace Marketplace allowlisting and through admin install, scoped to the whole domain, to groups, or to organizational units. When an admin uninstalls Claude from the Admin console, it is removed for everyone. The extension itself is available on Pro, Max, Ultra, Team, and Enterprise plans.